**"Always allow" on Microsoft 365 connector tools**

"Always allow" is a setting for tools in Claude's Microsoft 365 connector. When a tool carries it, Claude may use that tool without asking anyone first. Anthropic's changelog notice about the connector's write tools, written for Team and Enterprise accounts, states that this includes two particular situations: "Automatically approve" mode and some scheduled tasks.